The retry rule for OpenTelemetry span deliveries from the Claude API names the failures that earn a later attempt. On the network side, they are a timeout, a connection failure, a TLS failure, a DNS failure and an invalid address. Among HTTP responses from the destination's endpoint, they are `408`, `429` and any `5xx`. The number of retries is limited, and a failure outside these two groups is not retried.